Dmitri, a freelance translator, is between two jobs and has a minute to find one particular add-on in Claude. Now that three kinds of items share one list, he worries about scrolling past things that aren't his before he reaches what he wants.

Claude's Plugins page, which replaced the separate Skills, Connectors, and Plugins tabs, handles this in two ways. The user's own plugins are listed first, so if Dmitri is after one of his, it is at the top of the page. Quick filters also narrow the list to skills or to connectors. If he knows that the item is a skill, he applies the skills filter, and if it is a connector, he applies the connectors filter. He gets to the page by selecting Plugins in Claude's sidebar.